`Insertcalendar` is the Zoom Calendar API operation that creates a new secondary calendar, using POST on `/calendars`. It is one of four operations under the calendars tag in the inventory of the partner-built Zoom plugin in anthropics/knowledge-work-plugins. The other three act on `/calendars/{calId}`: `Getcalendar` retrieves the specified calendar, `Patchcalendar` updates it, and `Deletecalendar` deletes a calendar owned by a user.

```
POST   /calendars           Insertcalendar
GET    /calendars/{calId}   Getcalendar
PATCH  /calendars/{calId}   Patchcalendar
DELETE /calendars/{calId}   Deletecalendar
```